**I worry that a workflow run in Claude Managed Agents will miss clauses in contracts that look clean on first read. How do I get a real second pass?**

Describe the review structure in your prompt. The agent writes the workflow, a program that runs many agents in phases, and your instructions can guide how it splits and checks the work:

```text
In a run, use one agent per contract. Then have a second agent review every contract, not only the ones where the first agent found something, and look for what the first agent missed. Anything that fails the review gets redone and reviewed again.
```

Covering every contract means the clean-looking ones get reviewed as well. Each additional agent uses tokens. Dynamic workflows are part of Managed Agents (beta) under the `multiagent_20261001` type, unavailable on Amazon Bedrock.